# Checklist: moving an agent from Anthropic's cloud sandboxes to your own host

Claude Managed Agents (beta, header `managed-agents-2026-04-01`, on the Claude API and Claude Platform on AWS) can run an agent's tools in a `self_hosted` environment, where a worker process on your machine executes the tool calls. An agent written for Anthropic's cloud sandboxes carries path assumptions that need a second look.

**1. Pick the working directory explicitly.** A worker starts in the current directory. `/workspace` appears in sample code, but it takes effect only if you pass it through `--workdir` on the `ant` CLI or `workdir` (Go: `Workdir`) in an SDK.

**2. Tell Claude where the skills are.** Cloud sandboxes keep skills and repositories in `/workspace`. Your worker puts each skill in `<workdir>/skills/<name>/`, so with `--workdir /srv/agent` a skill named `invoices` lands in `/srv/agent/skills/invoices/`. When the directory differs from `/workspace`, edit the agent's system prompt so Claude can find the files.

**3. Check executable bits.** A skill may ship programs that the agent runs directly. CLI and SDK workers keep the permissions recorded in the bundle during extraction. If your own code downloads skills, it must set those permissions.

**4. Stop looking in `/mnt/session/outputs`.** That directory doesn't exist on a self-hosted sandbox, and the session's system prompt drops the cloud instruction to copy final deliverables there. Files remain where the agent wrote them, typically below the working directory, and the worker uploads none of them.

**5. Name a replacement.** Put one directory's full path in the agent's system prompt, and make sure the worker's file tools can write to it. A subdirectory of the working directory qualifies, such as `/workspace/outputs` under `/workspace`. A location elsewhere works only with an SDK worker, after you add it to `allowed_roots` (TypeScript: `allowedRoots`; Go: `AllowedRoots`).